**Q: Do attestations on the claude.ai Security posture page expire, or do they hold forever once saved?**

An attestation, meaning a person's recorded statement of how your organization stands on a security control, lasts until one of three events ends it:

1. Someone clears it or changes it.
2. Its end date, `review_date`, arrives. Security posture sets that date 90 days after the save, unless the person saves the attestation without an end date.
3. The control is automatic or information-only and its current value changes. For an accepted risk on some automatic controls, the check passing also ends it.

The third trigger doesn't cover manual controls, whose settings Anthropic cannot read. An attestation on `oauth_conditional_access`, for example, ends only through a person's action or its end date.